`type`, `mcp_server_url` and `token` make up the `auth` argument for a `static_bearer` credential in Claude Managed Agents (beta). This credential type suits MCP servers that accept a fixed bearer token, for instance an API key or personal access token, and it needs no refresh flow. In the Python SDK, with `vault` being the end user's existing credential collection:

```python
bearer_credential = client.beta.vaults.credentials.create(
    vault_id=vault.id,
    display_name="Linear API key",
    auth={
        "type": "static_bearer",
        "mcp_server_url": "https://mcp.linear.app/mcp",
        "token": "lin_api_your_linear_key",
    },
)
```